A rules referee for tabletop wargames loads a thick rulebook into every request to Claude Fable 5.1. Turns at the table take several minutes, and the developer's instinct says that paying once for longer storage must beat rereading the book repeatedly.

The prompt cache prices on the Claude API point the other way for this model. A cache read on Claude Fable 5.1 costs 0.025x the input price, $0.25 USD against $10 USD per million tokens at launch prices. Cache writes keep the standard multipliers: $12.50 USD for 5 minutes and $20 USD for 1 hour. A keep-alive request, which resends the unchanged prefix with `max_tokens: 0` every 4 minutes, re-reads the rulebook cheaply, so the 1-hour write premium is the larger bill.

One exception was measured: with 45-minute pauses, the keep-alive requests cost more than the premium. Read prices differ by model, so 0.025x doesn't transfer.